**Radiant Data Hub: CDFIs only?**

Not strictly. The Radiant Data Hub is a program of Pacific Community Ventures (PCV), a Bay Area community development financial institution (CDFI), and it is overseen by Chief Data Officer Sachi Shenoy. Its mission is to augment the data and AI capabilities of other mission-driven investors. Peer CDFIs are the focus, but Shenoy said in June 2026 that PCV is open to working with others who are doing similar, mission-aligned work. She gave the organization Sheconomy as a recent example.